**Six stop reasons with their own handling in Resumable Messages**

`tool_use`, `refusal`, `model_context_window_exceeded`, `max_tokens`, `server_timeout` and `pause_turn` are the `stop_reason` values that need reason-specific treatment when a Resumable Messages turn reaches its last response. Resumable Messages are a Claude API beta (header `resumption-2026-10-08`) in which a turn pauses and continues through a resumption token. The last response is the one whose `stop_details` offers no `available` token. For each of these six values, the client applies the handling defined for that stop reason, not the steps for `end_turn`. One warning applies to `refusal`: any tool calls in the refused response must not be run.